Keeping Zoom's embedded web interface intact means avoiding page-wide style resets; a rule like `* { margin: 0; }` is enough to break it. The safer pattern limits styles to the application's own container and its descendants:

```css
.your-app, .your-app * { box-sizing: border-box; }
```

This advice on global resets appears among the critical web notes of `build-zoom-meeting-sdk-app`, the Zoom Meeting SDK reference skill in the partner-built Zoom plugin in Anthropic's knowledge-work-plugins repository.